Notes that survive between agent sessions without any loss of fidelity come at a price on the Claude API: each read and each write costs a tool call, and only the content that the agent decided to record is preserved. Saving notes also does nothing to slow the growth of context inside the running session, which is the job of compaction or tool-result clearing. This trade of tool-call overhead for lossless cross-session persistence describes the memory tool, type `memory_20250818`.